**Settings glossary for file checks on claude.ai**

Claude Enterprise organizations that use Inference hooks can have their AI security server approve or refuse files that members upload on claude.ai. This beta feature, called a file check, sends the server a request known as a file frame. Some organizations can't use it, including those on a HIPAA-ready Enterprise plan. These settings shape its behavior.

- **Check files** and **Enforce verdicts**: The standard flow, where the server's verdict decides whether a covered upload goes ahead, needs both turned on.
- **Shadow mode** and the **rollout percentage**: The standard flow applies only outside shadow mode and inside the rollout percentage. **Limit by role** applies to file checks as well.
- **Send file content**: When on, the file frame carries the whole file. When off, the frame still holds metadata and sensitivity labels, which is enough to check Microsoft Purview sensitivity labels (MIP labels) without inspecting the full file.
- **File verdict timeout (ms)**: The time the server has to return its verdict. The upload waits in the meantime.
- **Failure handling**: Determines the outcome when the server doesn't answer. File checks and prompt checks use the same setting.
- **Endpoint** and **signing secret**: Both are the ones that Inference hooks prompt checks use.
- **Size limit**: Applied before Anthropic reads any labels. A file over the limit produces no file frame and is refused by default.
- **Allow with no check**: Under this option, an oversized file is neither checked nor refused. Anthropic also doesn't refuse such a file in shadow mode or outside the rollout percentage.